**Q: Asked Claude Code for split panes with my agent team. No teammates showing. What's missing?**

Check the terminal tooling that split panes rely on. If you explicitly requested split panes on macOS, Linux, or WSL, tmux must be installed and available in your PATH. Confirm it with this command:

```bash
which tmux
```

For iTerm2, verify two things: the `it2` CLI is installed, and the Python API is enabled in iTerm2 preferences.

In split-pane mode you view a teammate, one of the Claude Code instances coordinated by the lead session, by switching to its pane. Agent teams are experimental and disabled by default, so `CLAUDE_CODE_EXPERIMENTAL_AGENT_TEAMS=1` must also be set.